**Testing a new `wag` credential in three steps**

In Claude Managed Agents, `wag` is the vault credential type for workload authorization grants, a beta feature that lets an agent call an MCP server under its own identity. Creating one sends nothing to the server, so the test is a session run. First, send a message that needs one of the server's tools, and confirm the tool call if it requires approval. Second, find an `agent.mcp_tool_result` event with the tool's output among the session's events. Third, if the MCP server offers logs or a dashboard, check that the call is listed under the agent you expect.